Who writes the connect token into Kubernetes, you or a secrets tool? On a Helm install of a Claude Enterprise MCP tunnel, the answer picks how a leaked token gets replaced. A secrets tool leaves the current Secret in place with new contents, and the pods restart when you give `tunnel.tokenVersion` any new value and apply it. Storing the token by hand calls for a fresh Secret instead, and its name goes in `tunnel.connectTokenSecret`.